A hospital cafeteria manager reports on twelve counters each month. He needs one overall waste rate that gives busy counters more weight than quiet ones, he wants menu items sorted into a few named groups, and some rows have blank values that spoil his comparisons.

All three jobs call for calculated fields, which are formulas written inside a Google Data Studio (formerly Looker Studio) report. The skill `data-studio-calculated-fields` writes such fields and validates them. It belongs to Data Studio Skills - Automations.app, a plugin that can be added from the Claude marketplace with "Add to Claude". The skill covers four kinds of field: KPIs (key performance indicators), weighted ratios, CASE groups, and null-aware comparisons. His overall waste rate is a weighted ratio, the menu categories are CASE groups, and the comparisons that must cope with blanks are null-aware comparisons.